**What goes in the OpenSSL extension file for an MCP tunnel server certificate? Doing the manual Helm route.**

Three lines. For MCP tunnels on Claude Platform (research preview) installed without programmatic access, export `TUNNEL_DOMAIN` with your tunnel's domain and write:

```bash
cat > data/tls.ext <<EOF
subjectAltName = DNS:${TUNNEL_DOMAIN},DNS:*.${TUNNEL_DOMAIN}
authorityKeyIdentifier = keyid,issuer
extendedKeyUsage = serverAuth
EOF
```

The wildcard entry is mandatory: the certificate's SAN (subject alternative name) must include `*.<tunnel-domain>`. Claude reaches your servers at subdomains such as `docs.<your-tunnel-domain>`, one per route. The certificate isn't for an HTTPS listener. The proxy listens on plain WebSocket, and this certificate secures the inner TLS that travels inside that WebSocket stream.